# Before and after: the Claude Code VS Code extension at version 2.1.335

The December 3, 2026 release of the Claude Code extension for VS Code altered shortcuts, labels and sign-out. The "new look" below is the interface governed by the `claudeCode.newLook` setting, which became a checkbox in the same release.

| Area | What 2.1.335 did |
|---|---|
| Focus Claude on Windows | Changed the shortcut to Alt+Y |
| New tab on Windows | Changed the shortcut to Shift+Alt+Y |
| Mode called "Edit automatically" | Renamed it "Accept edits", as in Desktop and the terminal |
| Mode menu in the new look | Limited it to modes, with Effort and Ultracode in the model and `/` menus |
| Sessions you put in plan mode | Made them reopen in plan mode after a reload, a restart or from session history |

The shortcuts moved because Windows itself takes Ctrl+Esc and Ctrl+Shift+Esc.

One setting was added for editor layout. With `claudeCode.openSessionsInActiveGroup`, a session chosen from the session list opens in the active editor group instead of a new one.

Sign-out became more explicit about its result. If no Claude view is open and the sign-out fails, the extension shows an error, and you may stay signed in. When Claude Code runs behind a process wrapper, the notice says where the sign-out ran.